**Planning customer messaging around what an app can't observe**

Before launch, a team can ask three questions. How will the product learn that a customer disconnected it, given that Anthropic won't say? What will it display when spending is refused, given that neither the cap nor its usage can be read? How will customers hear about a link or unlink if an Anthropic email never arrives? These questions come with Linked billing (Claude Platform, beta), where customers approve, cap and unlink an app on Anthropic's pages instead of inside the product.